Whenever checkout fails at a furniture retailer, the first responder opens a new Slack channel such as `incident-checkout`. Raj, the support engineering lead, keeps a checklist item reminding people to add Claude, and at 3 a.m. it gets skipped.

A channel-name prefix in Claude Tag on-call replaces that checklist item. On-call puts Claude on incident response in Slack on the Team and Enterprise plans. With a prefix like `incident-` set at `claude.ai/oncall`, Claude joins a public channel when it's created with a matching name or renamed to one. A channel opened mid-incident gets Claude without anyone adding it.

There are two exceptions. A prefix never adds Claude to a private channel, and it never adds Claude to a channel shared with another organization. For a private channel, someone types `/invite @Claude` in that channel in Slack.